Spreadsheet lookups are how a trade-show lead-scoring vendor has been comparing client names with Anthropic's qualifying customers, using rules that an analyst made up. The team isn't sure the results hold.

For Enterprise Frontier Safeguards (EFS) on Claude Platform, the rules come from Anthropic. The platform's Anthropic account team supplies a matching script together with its instructions. The vendor then has two options for checking a customer against the eligibility list: run the script, or apply the rules in the instructions with its own tools. The analyst's lookups are fine only if they follow those rules.

Either way, the match runs on the vendor's own systems. The check doesn't send Anthropic the customer list or any customer's name. Only clients with a direct agreement with the vendor can be eligible, whatever the match shows.